**`tool_result` entries in the orchestration-mode subagent loop**

A `tool_result` entry answers one `tool_use` block, and the subagent loop in Anthropic's Python orchestration-mode example for the Claude API builds one for each such block in a response. Unless a `report_findings` call has ended the task, all entries travel together in a single user message. A tool name that the loop does not recognize produces an `unknown tool` output marked as an error.

```python
tool_results.append(
    {
        "type": "tool_result",
        "tool_use_id": block.id,
        "content": output,
        "is_error": is_error,
    }
)
# after every block is handled
if report is not None:
    return report
messages.append({"role": "user", "content": tool_results})
```